`citations` and `max_content_tokens` are optional fields of the web fetch tool definition in the Claude Messages API. Setting `citations` to `{"enabled": true}` turns on citations for fetched content. `max_content_tokens` sets the maximum content length in tokens, and longer content is truncated; the limit is approximate and covers text, not binary content such as PDFs. The web fetch tool in the Managed Agents toolset comes without `citations` but accepts `max_content_tokens`.

```json
{
  "type": "web_fetch_20250910",
  "name": "web_fetch",
  "citations": { "enabled": true },
  "max_content_tokens": 100000
}
```